**Q: We run several subsidiaries in different currencies. My understanding is that the NetSuite AI Companion plug-in's guidance covers that, and SuiteQL safety too. Correct?**

Yes, both are covered, according to the plug-in's listing in the Claude marketplace. The listing names five areas in which NetSuite AI Companion guides AI assistants that use NetSuite AI Connector:

1. The correct tool-selection order
2. Output formatting
3. NetSuite domain knowledge
4. Multi-subsidiary and currency handling
5. SuiteQL safety guardrails

Your subsidiary and currency concern falls under the fourth item, and SuiteQL safety is the fifth. Keep in mind that the plug-in, which is compatible with Claude, still requires the NetSuite AI Connector Service before any NetSuite data can be accessed.